A developer who has just made a first call to the Claude API has several things left to explore, including models, features, client SDKs and authentication. One subject comes ahead of those, because every Claude integration relies on it: the patterns of the Messages API. Anthropic's quickstart points to "Using the Messages API" as the immediate follow-up and saves the broader topics for when the basics feel comfortable.